Two code paths coexist in an event-ticketing backend: seating questions are streamed from Claude through `$client->messages`, and an experimental concierge streams through `->beta->messages`. The developer wants one PHP function that assembles the finished reply for both and wonders whether a single setup line will do.

In the Anthropic PHP SDK, `MessageAccumulator` builds the complete message from stream events, and it has a separate factory method for each kind of stream. `forMessages()` serves streams from `$client->messages`, while beta streams need `forBetaMessages()`. The shared function picks one at the start:

```php
use Anthropic\Lib\Streaming\MessageAccumulator;

$accumulator = $isBeta
    ? MessageAccumulator::forBetaMessages()
    : MessageAccumulator::forMessages();

foreach ($stream as $event) {
    $accumulator->accumulate($event);
}
```

`$isBeta` is the application's own flag. After the loop, check `isComplete()` and then call `message()`. Any `instanceof` tests on beta events use the `Beta`-prefixed classes in `Anthropic\Beta\Messages`.